**From branch to review: the stages of a change to the `anthropic` Rust crate**

This sequence arranges rules from the CLAUDE.md file of anthropics/anthropic-sdk-rust, the repository of the Anthropic SDK for Rust, in the order a contributor might meet them.

**Stage 1: choosing the base.** If the work is hand-written code for an API feature that is not yet released, it targets that feature's own branch. This rule is shared by the Claude SDKs and the CLI.

**Stage 2: writing the code.** The library forbids `unsafe` and has `clippy::pedantic` turned on. The crate's exceptions sit in `src/lib.rs` with a reason for each. An additional `allow` goes only on the item it is meant for.

**Stage 3: documenting it.** A public item gets a doc comment. Because an editor's hover displays the first line first, that line has to stand alone. The `# Errors` section names what can go wrong, and links take the form `` [`Type`] `` so that rustdoc checks them.

**Stage 4: testing it.** A test for generated code is added in the generator, since generated tests cover generated code. Hand-written code gets hand-written tests. To verify what goes on the wire, a test starts a scripted server from `tests/support` and asserts on the request that the server got. To run without reqwest as well, a test uses `transport::mock`, taking answers from `MockHttpClient` and waits from `InstantSleep`.

**Stage 5: catching up with the base.** Branches for unreleased features get force-pushed. The contributor rebases with:

```
git rebase --onto <new-base> <old-base-sha>
```